During testing of a podcast hosting service's connector, the browser bounces between the service and Claude's approval page without end. The developer's code reloads the stored request, sees the same hint, and redirects again every time.

The hint is `idp_hint=claude`, the parameter that Claude adds to its authorization request when someone picks **Continue with Claude**. It asks the connector's authorization server to sign the person in with Claude and skip the login form. In signing in with Claude (beta), the server should act on this parameter only once for each saved Claude request.

For the podcast service, that means sending the sign-in request, or showing the optional Continue with Claude page, the first time only. The same saved request doesn't trigger it again, so the person can't get stuck in a redirect loop.